**`effort`, `max_tokens` and streaming: the agentic coding baseline**

`output_config.effort`, `max_tokens` and streaming are the three request choices to settle first when Claude Opus 5.6 does agentic coding through the Claude API.

- `output_config.effort`, the main control over how much the model thinks: start at `medium`, the default.
- `max_tokens`, a limit that thinking also counts toward: set it to 128,000.
- Delivery: stream the response.

The effort value is a starting point, and other levels, including `low`, deserve testing on the application's own tasks.